Seasonal staff at a ski resort log in through a separate identity provider, and several internal services block them from pricing tools by comparing the provider's URL. To upgrade self-hosted Claude Managed Agents from 0.17.0 or earlier, the developer must move that provider from `http://` to HTTPS, which changes the string those rules compare.

Add the HTTPS URL to every rule in your other services that matches the issuer's URL, and do it before switching. A deny rule that you miss raises no error. It silently stops applying. Four places need a look:

* The rules and grants of your own authorization service
* Rules on the `actor_iss` claim of agent tokens
* Rules on headers that you fill with `from: creator_issuer`
* Rules on `principal.issuer` in callback requests for short-lived tokens

After that, the provider's `iss` claim and the server's `issuer_url` can change.